**Showing Claude a look**

A person who wants a webpage to follow a particular visual taste can show examples of that taste. If a portfolio elsewhere has the organic, hand-crafted quality they are after, a PNG screenshot of it communicates the direction. A snippet of UI code from an appealing design does the same job. Uploaded to Claude, these materials serve as design inspiration, and Claude reads the intended aesthetic from them.